# BM25: lexical search for RAG pipelines

BM25, short for Best Match 25, is a popular algorithm for lexical search in retrieval-augmented generation (RAG) pipelines, and it is the one taught in Anthropic's Claude with Google Cloud's Vertex AI course. Lexical search means classic text search: it matches the exact terms of a query, whereas semantic search matches on meaning.

The algorithm handles a query in four steps.

1. **Tokenize the query.** The user's question is broken into individual terms.
2. **Count term frequency.** BM25 checks how often each term appears across all documents.
3. **Weight terms by rarity.** The less frequently a term is used, the higher its importance score.
4. **Find the best matches.** The chunks returned are those holding more instances of the higher-weighted terms.

Rarity weighting in the third step carries the central idea. Common words such as "a" or "the" matter far less for search than a rare term such as the incident ID "INC-2023-Q4-011". Take the two-term query "a INC-2023-Q4-011". The word "a" has a frequency of 5 and is given low importance, while the ID has a frequency of 1 and is given high importance.

The effect shows up in the ranking. When a query includes a rare term like this ID, a document containing it is placed much higher than a document that overlaps with the query only in ordinary words. On the course's incident query, where semantic search alone brought back an unrelated section, BM25 gives priority to the sections that contain the specific search term.